**ZDR org on Claude Platform on AWS. What's the path to HIPAA readiness through the Claude Console, and does our current private offer cover it?**

The path runs through a second organization. Enabling HIPAA readiness in the Claude Console requires an organization without a Zero Data Retention (ZDR) arrangement, so yours can't be the one. Set up a separate organization in another AWS account.

Your current offer doesn't stretch to it, because the separate organization needs an active private offer as well. After that offer is accepted, allow a day or more for the **HIPAA compliance** card to appear, and sign in with the Admin role to use it. Enabling covers that whole organization and can't be reversed. If you can't meet the requirements, your Anthropic account representative or the Anthropic sales team is the contact.